A tabletop-game companion asks Claude for dungeon maps, which arrive as drawing markup inside the reply text. The developer is about to write a script that cuts the markup out of every transcript and opens it in a browser.

That script is unnecessary with the full report viewer of the `/claude-api hillclimb` eval workflow. Fenced `html`, `svg` and `json` code blocks in an assistant turn's `content` automatically get a "> Render" toggle. A trace turn stored verbatim is enough:

````json
{"role":"assistant","content":"Here is the map:\n```svg\n<svg>...</svg>\n```"}
````

One exception matters. If the same turn carries an `attachments` list, which points to artifact files saved on disk, the viewer suppresses the toggle for fenced blocks in that turn's text. The toggle is also a full-viewer feature: the lite report only links each trace file.